**Saving staff time is nice, but what does automating documents change for Alter Domus's business and the funds it serves?**

Anthropic's case study points to a few effects. Because document volume no longer translates directly into manual review, the fund administrator can take on new mandates and put the capacity it gains into the parts of its service that need a person. Where document review sits on the path to onboarding, faster processing by its Claude-powered engine also helps new funds go live sooner. The case study adds that answers from DomusAI, Alter Domus's internal AI assistant, are more consistent across teams and jurisdictions because everyone draws on the same knowledge.